To format code in the Anthropic SDK for Python and have lint issues fixed automatically, a contributor runs the format script. Linting has a script of its own in the anthropic-sdk-python repository.

```sh
# format and fix issues automatically
$ ./scripts/format

# lint
$ ./scripts/lint
```

The project uses ruff for both jobs, and the issues that `./scripts/format` fixes are all of the ruff issues.